**Q: The very first pair in my capture is a `MISMATCH`. Does that show we're already losing Claude Opus 5.5's reasoning on turn two?**

Check one more line before concluding that. For each pair of consecutive Claude API requests, `prefix_diff.py` prints:

```text
replayed thinking blocks in the later request: N
```

If N is 0, the later request carried no `thinking` block for the API to validate, so the pair proves nothing about preserved thinking, the check that ties replayed blocks to the conversation that produced them. That applies to `MATCH` just as much as `MISMATCH`. A zero is common on the first pair of any conversation, and also in harnesses that strip thinking before resending. For evidence in either direction, look at pairs where N is above 0.